**Q: We install our Claude Desktop configuration file with a script and never touched the SSH download setting. I assume it stays restricted by default?**

Not with a script-installed file. From Claude Desktop v6.6395.0 (2026-11-17), an unset `remoteFileDownloads` (beta), the key for SSH and WSL file downloads, allowed all but blocked file types from SSH hosts and WSL in Code.

Device policy for the app, a configuration server, the Admin Console or managed Claude Code settings kept it `limited`. A script-installed file did not, so `limited` had to be set in that file:

```json
{
  "codeSurface": {
    "remoteFileDownloads": "limited"
  }
}
```

The key accepts `all`, `limited` or `none`.